**Q: I'm still learning valuation. Once the cash flows are discounted, how does a model from the dcf-model skill arrive at a share price?**

The valuation summary in the dcf-model skill of Anthropic's financial-services repository bridges from present values to a per-share figure. It combines the sum of the present values (PV) of the free cash flows (FCFs) with the PV of terminal value to give enterprise value. Net debt is then subtracted to reach equity value. After that, the summary lists shares outstanding in millions, the implied price per share, the current stock price, and the implied upside/(downside) as a percentage. The summary belongs to the Discounting & Valuation part of the DCF (discounted cash flow) sheet.